**I'm the admin who picked our Claude Code gateway in the Enterprise Admin Console. Can I limit the developers' firewall rules to just the gateway's address?**

That isn't enough. When your cloud provider or gateway for Claude Code is set in the Enterprise Admin Console, developers who sign in to your organization also need access to certain Anthropic hosts.

The general rule may be what misled you: on Amazon Bedrock, Google Cloud's Agent Platform, Microsoft Foundry, or a signed-in Claude apps gateway session, model traffic and authentication go to the provider or gateway. Configuring it through the Enterprise Admin Console adds a requirement on top. Plan an allowlist with both parts, the provider or gateway and the Anthropic hosts required for developers who sign in to the organization.